After swapping only the model ID from Claude Fable 5.2 to Claude Opus 5.6, the maker of a garden-irrigation planner assumes that every other setting carried over. Her requests never specified how hard the model should work, so she expects no change there.

Leaving it unspecified means accepting each model's own default. On the Claude API, the effort parameter, which steers how much a model thinks, defaults as follows:

| Model | Default effort |
| :-- | :-- |
| Claude Fable 5.2 | `high` |
| Claude Opus 5.6 | `medium` |
| Claude Sonnet 5.6 | `medium` |
| Claude Haiku 5.5 | `medium` |

Her swap therefore moved the planner from `high` to `medium` without any edit to that setting. To run Claude Opus 5.6 at `high`, or any model at a level other than its default, she has to set effort explicitly.